**Does `client.messages().create(params)` in Anthropic's Rust SDK hand me the finished message directly, like an ordinary blocking call?**

No. The call is asynchronous and it can fail, so you follow it with `.await?`. That requires an async `main` that returns `anthropic::Result<()>`, carries the `#[tokio::main]` attribute and finishes with `Ok(())`:

```rust
use anthropic::{
    Client,
    types::messages::{MessageCreateParams, MessageParam, Model},
};

#[tokio::main]
async fn main() -> anthropic::Result<()> {
    let client = Client::from_env()?;
    let params = MessageCreateParams::builder()
        .model(Model::ClaudeOpus5_6)
        .max_tokens(1000)
        .messages([MessageParam::user("Explain tides briefly.")])
        .build();
    let message = client.messages().create(params).await?;

    println!("{}", message.text());
    Ok(())
}
```

`.await` waits for the Claude API to respond, and `?` passes any error out through the return value of `main`. The project needs both the `anthropic` crate and `tokio` with the `macros` and `rt-multi-thread` features.